Data held in Notion, Google Drive, Dropbox, Granola, Wispr Flow or elsewhere can be pulled directly into a hosted document, and colleagues can be brought in by email invitation. Once invited, a teammate may view, comment or edit from whichever AI agent they use. Both features are described in the Claude marketplace listing for Docfarm, a plugin for collaborating on content built with AI.